Root-cause categorization in `/claude-api hillclimb`, the workflow for improving a Claude-powered app against a fixed eval, runs once the test score has stalled. Its scope is all failures still present in the train split, the cases whose transcripts are read while iterating. A newly spawned analyzer subagent does the sorting, isolated in the same way as the analyzer used in each ordinary round. For every failed case it reads as much of the transcript as it needs to decide which root-cause bucket applies.